The engineering lead at a small logistics software company looked back over a quarter of sprint tickets and noticed how few of them concerned what her AI agent actually did for customers. Most covered plumbing: securing the environment it ran in, tracking its state, controlling what it was permitted to do, and rewriting its loop each time a new model came out. She wondered whether any of that could be handed off.

Claude Managed Agents, on the Claude Platform, is aimed at that problem. Anthropic's description of a Code w/ Claude 2026 session says building agents used to mean spending development cycles on four things: secure infrastructure, state management, permissioning, and reworking agent loops for every model upgrade. According to that description, Managed Agents now handles this layer for developers. Those four items match the categories filling her team's tickets.